### Does the second call still need the compaction settings?

*Once the API has paused and handed me a summary, compaction is finished. Can my follow-up be a plain request with no beta header or edit?*

Keep both. A request that contains a `compaction` block returns a 400 error without the edit. Anthropic's Python example for threshold compaction (beta) sends the beta header and the edit again, leaving out `pause_after_compaction`:

```python
response = client.beta.messages.create(
    betas=["compact-2026-01-12"],
    model="claude-opus-5-6",
    max_tokens=16000,
    messages=messages,
    context_management={"edits": [{"type": "compact_20260112"}]},
)
messages.append({"role": "assistant", "content": response.content})
```

Here `messages` is the rebuilt list (the block plus preserved turns), or the full history if no summary came back. The `response.content` from this second call is what gets stored as the assistant's final message.